**Q: What would have happened to Blank Metal's sales pipeline without Claude?**

Elli Rader, Blank Metal's Chief Revenue Officer, was for a while essentially a one-person business development operation, and she told Anthropic that the firm could not have kept up. "We just simply wouldn't have been able to handle the volume of leads," she said. In her view, clients would have been very frustrated at not getting a fast response and would have gone elsewhere. She tied this to Blank Metal being a new company, founded in 2025, for which strong relationships with incoming clients are vital, so it cannot afford to slip in business development operations.